Claude for commerce builds each of its two agents three times over. The shopping agent, used by customers inside an app, and the merchant agent, used by the people running the store, each have a working implementation on the Messages API, another on the Claude Agent SDK, and a third on Claude Managed Agents. The open-source blueprint also includes a Claude Code plugin that scaffolds the same agent design against a developer's own systems.